Priya, a graduate student in education, was building a literature table and needed one sample size per finding. The September 2026 Anthropic Education Report "How people check Claude's work" seemed to shift its count from one result to the next, and she suspected a typo.

The counts differ because the report used two kinds of data. Open-ended accounts, the stories Claude Academy participants told about real work with Claude, were analyzed from all 129 transcripts. Unfinished interviews were kept because partial interviews frequently contained a meaningful work story. Survey figures come only from the subset of participants who reached the survey, which was n=95–98 depending on the item.

Her table needs two rows for this report: 129 transcripts for the open-ended analysis, and 95 to 98 respondents for survey figures, with the exact number varying by item.